**Q: If I record a workflow once with one set of inputs, it can be reused with different values later, can't it?**

Yes. Anthropic's article "Best practices for computer and browser use with Claude" (May 13, 2026) illustrates this with a made-up five-step expense report workflow recorded with the amount `"150.00"` and later requested for $85.50. The playback service builds a prompt from the demonstration context, all the annotated screenshots and the specific values in the new request. Claude adapts the amounts and descriptions to the current task; the guidance covers the Claude 4.6 family and Opus 4.7. One limit applies: if a workflow's input token count makes this impractical, Anthropic recommends compacting the workflow first and then using it as an example.